**Comparing four tool configs in the `anthropic_beta_agents` data source**

The Anthropic Terraform provider (`anthropics/anthropic`) manages an Anthropic organization and its Claude Managed Agents resources as code. It is in public beta, and breaking changes may require updates to a configuration. Its `anthropic_beta_agents` data source returns agents in a read-only list named `items`. Per-tool settings for the agent toolset appear under `items.tools.agent_toolset_20260401.configs`. Four of those entries are compared here.

| Entry | `enabled` (Boolean) | `permission_policy` (Attributes) | Other attributes |
|---|---|---|---|
| `glob` | yes | yes | none |
| `grep` | yes | yes | none |
| `read` | yes | yes | none |
| `web_fetch` | yes | yes | `allowed_domains`, `blocked_domains`, `max_content_tokens`, `url_sources` |

The `glob`, `grep` and `read` entries are identical in shape. Each has exactly two read-only attributes: the Boolean `enabled`, and `permission_policy`, which the schema describes as the permission policy for tool execution. Inside `permission_policy`, each of the three tools has three read-only nested attributes, named `always_allow`, `always_ask` and `auto`. The schema lists no fields within any of them.

By contrast, `web_fetch` has six read-only attributes. It shares `enabled` and `permission_policy` with the other three and adds four more. Both `allowed_domains` and `blocked_domains` are of type List of String, `max_content_tokens` is a Number, and `url_sources` is an Attributes block. A reader looking for domain lists or a content token figure will therefore find them on `web_fetch`, and not on `glob`, `grep` or `read`.